Two chores come with calling the Claude API through `curl`: composing JSON bodies by hand and attaching the correct `anthropic-beta` header. A command-line tool from Anthropic removes both. It accepts typed flags or YAML on stdin as the request body, and it fills in the header whenever the `beta:` prefix is used. The tool is `ant`, the Anthropic CLI, and each API resource is available in it as a subcommand.